**Q: Is there one rule of thumb for designing a Claude agent so it doesn't fly blind?**

Always ask this while designing it: "How will Claude know if this action worked?" Then supply whatever the answer calls for, which means both tools and instructions that let Claude observe the results of its actions. The question applies no matter what the agent touches, whether files, APIs or user interfaces. If an action in your design has no answer to it, Claude will have no way to see that action's outcome. Close the gap with a tool that exposes the result and a system prompt instruction telling Claude to check it.